**Which finding to believe about a lost thinking block**

An engineer reads the request builder, suspects a reminder that is injected and later stripped, and wants firmer proof that it costs Claude Sonnet 5.5 its earlier reasoning. Code reading is the weakest of three kinds of evidence for an edit that breaks preserved thinking, the check binding `thinking` blocks to the history before them. Comparing one request body with the next is stronger. Strongest is what the Claude API itself reports about the request, known as its diagnosis.